Before contacting Zoom about a Video SDK problem, a developer should gather SDK logs, record the SDK version and platform, and write down the steps that reproduce the issue. The last of the four steps is reaching Developer Support at devsupport.zoom.us, and the developer forum at devforum.zoom.us is offered as another resource. This sequence comes from the Video SDK troubleshooting reference in the Zoom plugin for Claude, under the heading "Getting Support".